**When a dynamic workflow run starts in Claude Managed Agents, it pulls its workers from my roster, correct?**

No. In Claude Managed Agents (beta), a workflow run doesn't use the roster at all. The roster is `subagents.predefined_agents`, the agents your agent delegates to directly. A run is the background execution of a workflow, a program the agent writes to run many agents in phases, and it has two sources of workers: the agents listed in `workflows.predefined_agents` and agents the workflow defines itself. A specialist that should take part in runs has to be listed under `workflows`.

The features are independent, so an agent can run dynamic workflows with or without a roster and an advisor. These settings belong to the `multiagent_20261001` type, which Amazon Bedrock doesn't accept.